Sonnet 4.5's accuracy on BrowseComp-Plus went from 60.4% to 67.2% after one addition, according to Anthropic's April 2026 article on agent harness design. The model was given a place to save context as files, which it could read back whenever it needed them. Anthropic cited the result as an example from agentic search, and it calls this approach to persisting context a memory folder.